A ticketing company sweeps its whole monorepo for bugs with Claude Opus 5.5 doing all the reading, and the bill is higher than the team likes. One option on Claude Managed Agents is to keep Opus 5.5 as the orchestrator, the model that hands out work, and let Claude Sonnet 5.5 subagents examine each part.

Anthropic's internal defect-search benchmark (about 22 million tokens of Python) measured this pairing, with the orchestrator at `high` effort. It scored a mean F1 of 0.831 for $139 per run. Opus 5.5 alone at `medium` scored 0.827 for $200, so the pairing about matched it for 31% less. Opus 5.5 alone at `high` scored 0.850 for $236; the pairing was 1.9 points lower and 41% cheaper. A team now at `medium` has a promising swap to test, while a team at `high` would be accepting a small quality loss.